`limit` and `page` are the pagination query parameters of the Claude Compliance API's beta endpoint `GET /v1/compliance/organizations/{org_uuid}/user_preferences`, which lists Enterprise members' personal preferences. `limit` sets the maximum number of results and defaults to 20, with a minimum of 1 and a maximum of 100. `page` retrieves the next page of results. Members appear in the order they joined the organization, oldest first.

```bash
curl "https://api.anthropic.com/v1/compliance/organizations/$ORG_UUID/user_preferences?limit=100" \
    -H 'anthropic-version: 2026-10-21' \
    -H "Authorization: Bearer $ANTHROPIC_COMPLIANCE_API_KEY"
```